**The model catalog in Claude Desktop on 3P**

The model catalog is a signed catalog that labels the model picker in Claude Desktop on third-party (3P). The app fetches it from `downloads.claude.ai` at launch and then every 5 to 15 minutes, and devices installed with the offline installer fetch it too. The app doesn't need the catalog to run, and a blocked request affects nothing else. While the catalog is unreachable, sessions still start, and the model picker keeps the names and effort options that the app last fetched or shipped with.